The office manager of a small architecture studio has hooked up only the studio's email so far, and he asks whether searching is worth trying before chat and file storage are added. The search skill in Anthropic's enterprise-search plugin answers this directly: "If only one source is connected, still provide useful results from that source". Claude is told to run the search against email alone and return what is useful there. This differs from having no MCP sources connected, in which case Claude explains that at least one source is needed and points to the MCP settings. The plugin's README says any combination of sources can be connected, and that connecting more makes answers more complete.